**`ccr_agent_proxy_credential_updated` versus `ccr_agent_proxy_rule_updated`**

`ccr_agent_proxy_credential_updated` records a change to a Claude Tag Bundle credential's name, hosts or `auth`, with the credential's `id` in `credential_id`. `ccr_agent_proxy_rule_updated`, when it concerns a credential, records a change to that credential's hosts or paths, with the `id` in `injected_credential_id`. Hosts are on both lists, so changing them writes both events to the Activity Feed.